The Open Targets connector for Claude supports target discovery for a disease. Given a prompt such as "What are the top five targets associated with Alzheimer disease?", the Open Targets Platform provides a ranked list of targets based on overall association scores, plus a breakdown of the evidence across multiple data types. Follow-up questions about those targets and that evidence can come next.